Arjun inherits a script from a teammate who left, and the secret string it used to call the company's Claude organization is nowhere to be found. He asks whether Anthropic's stored copy could fill the gap, and how to tell which of several keys the script used.

API keys for a Claude organization are created under **Organization settings > API**. In an Enterprise Admin Console deployment of Claude Desktop, Anthropic stores each of these keys as a hash, a one-way fingerprint, and not the key itself, so the full value isn't what Anthropic holds.

Anthropic does store descriptive details about every key: its name and scopes, a hint made of the key's first and last few characters, and who created, disabled, or deleted the key and when. The name, the creator, and the hint are what distinguish one key from another.